Order matters when a developer first tries out Linked billing, the beta Claude Platform OAuth feature for customer-paid Claude usage. With the OAuth app set up but not yet live, the person who will approve for the test customer can't link it unless they have been added first. Only then can the developer link and bill that customer, and afterward test and publish the app. The people allowed to link at this pre-launch stage are the app's test users.